A rebalance calculation can produce a share count that isn't a whole number. In Anthropic's Claude for Financial Advisors plugin, the instruction for that case is to point out the fractional count to the advisor and suggest whole shares or, where the custodian supports it, an order stated in dollars. This belongs to a step whose principle is "flag, don't silently assume" and which runs before the draft plan is finalized: the execution feasibility check of the portfolio-rebalance-review skill.